An agent in Claude Managed Agents can end up able to search and fetch from the web even though its configuration never names a web tool. This happens when the toolset is declared with no overrides, as a bare `{ "type": "agent_toolset_20260401" }`, which turns on all eight tools, `web_search` and `web_fetch` included. Relying on the environment to contain them works under just one of its `networking` choices, namely `limited`.